Walking through every message batch takes more than one response, because the Claude API paginates its list methods. Ruby developers using the Anthropic SDK don't have to request successive pages by hand. Indexing as `page.data[0]` picks one entry out of the page already fetched, while the list response's `auto_paging_each` method carries on into later pages automatically.

```ruby
anthropic = Anthropic::Client.new
page = anthropic.messages.batches.list(limit: 20)

page.auto_paging_each do |batch|
  puts(batch.id)
end
```